**`<sample_input>` and `<ideal_output>`**

`<sample_input>` and `<ideal_output>` are XML tags for structuring an example inside a prompt for Claude. The `<sample_input>` tag wraps the example input, and the `<ideal_output>` tag wraps the answer that Claude should give for that input. Using XML tags such as these to structure examples clearly is a best practice for prompts that contain sample input/output pairs. In a prompt that classifies tweets as "Positive" or "Negative", a tagged pair looks like this:

```
<sample_input>
Great game tonight!
</sample_input>
<ideal_output>
Positive
</ideal_output>
```